**Q: If one of our organization webhooks shows up in the Claude API list, that means it's receiving deliveries, right?**

Not necessarily, because an endpoint in the list can be disabled. Check its `state` field. In the response of the beta endpoint `GET /v1/organizations/webhooks`, every organization webhook endpoint has a `state` that says whether deliveries are sent to it. The field has two possible values, `"enabled"` and `"disabled"`. An endpoint marked `"enabled"` is sent deliveries, and one marked `"disabled"` is not. For a disabled endpoint, the neighboring `disabled_reason` field holds the explanation if Anthropic disabled it automatically.